An Owner of a Claude Enterprise organization under the HIPAA configuration cannot assume that every feature outside the Business Associate Agreement (BAA) starts switched off. Some uncovered features are usable with no Owner action, so the Owner should instruct members that protected health information (PHI) stays out of any Claude Code or Cowork feature that is both Available and Not covered. Local MCP servers belong to this group, as do the Claude Code extensions for JetBrains and VS Code.